# Troubleshooting: is the fault in the Rust project or in the request?

**Symptom.** A Rust program that should call Claude Opus 5.6 prints no reply.

**Step 1: check dependencies.** The Rust SDK, which is in beta, is the `anthropic` crate. The minimal example also adds Tokio with two features:

```bash
cargo add anthropic
cargo add tokio --features macros,rt-multi-thread
```

**Step 2: compare against a minimal program.**

```rust
use anthropic::{
    Client,
    types::messages::{MessageCreateParams, MessageParam, Model},
};

#[tokio::main]
async fn main() -> anthropic::Result<()> {
    let client = Client::from_env()?;
    let params = MessageCreateParams::builder()
        .model(Model::ClaudeOpus5_6)
        .max_tokens(1024)
        .messages([MessageParam::user("Hello, Claude")])
        .build();
    let message = client.messages().create(params).await?;
    println!("{}", message.text());
    Ok(())
}
```

Look for `#[tokio::main]` above `main`, `.build()` closing the builder, `.await?` after `create(params)`, and `message.text()` for the reply.

**Step 3: take Rust out of the picture.** Install `ant`, the Claude Platform CLI, whose releases are on GitHub under `anthropics/anthropic-cli`:

```bash
curl -fsSL https://platform.claude.com/install/ant.sh | sh
```

After signing in with the CLI, send the equivalent request over raw HTTP. The access token for the `Authorization` header is supplied by `ant auth print-credentials --access-token`.

```bash
curl https://api.anthropic.com/v1/messages \
  -H "Authorization: Bearer $(ant auth print-credentials --access-token)" \
  -H "anthropic-version: 2026-10-21" \
  -H "content-type: application/json" \
  -d '{
    "model": "claude-opus-5-6",
    "max_tokens": 1024,
    "messages": [{"role": "user", "content": "Hello, Claude"}]
  }'
```

This call targets the Messages API endpoint, declares the API version and JSON content type in headers, and sends `model`, `max_tokens` and `messages` in the body. A reply here shows that the request values are accepted, which narrows the search to the Rust project and its environment.